**Launch day for Claude Enterprise is next week. Should we turn on everything for everyone and rely on spend limits?**

Decide who gets which surface first. Surface access is the first gate on consumption, ahead of token-level limits, and giving everyone Claude Code and Claude Cowork on day one is the fastest way to generate unexpected usage. Both consume tokens at a significantly higher rate than standard chat.

Roll these higher-intensity surfaces out in waves, beginning with the teams most likely to use them productively. You can do this with groups and the custom roles assigned to them. The gating applies only to members whose organization role is Custom; those on the built-in User role keep everything enabled org-wide.